Each time a cloud profile or tenant ID changes, Rafael edits settings on every engineer's computer, although his team already runs a server that hands Claude Desktop its remote configuration, called a bootstrap server.

Claude Desktop v1.25927.0 (2026-08-04) let a bootstrap server deliver these keys:

- `disableDeepLinkRegistration`
- `microsoftAuthBroker`
- `userContentRendererUrl`
- `inferenceFoundryTenantId` and `inferenceFoundryClientId`
- `inferenceCredentialHelper`, with its TTL, timeout, and silent-refresh keys
- `inferenceBedrockProfile`, `inferenceBedrockAwsDir`, and `inferenceBedrockAwsCliPath`
- `inferenceVertexCredentialsFile`

Rafael moves these values to the bootstrap server and updates them in one place. He also warns the engineers about one condition: the keys that name a local executable go through the `trustBootstrapLocalExec` consent prompt. That key was renamed to `trustBootstrapDelivery` in v1.26832.0 (2026-08-06), with the previous name still accepted.